**Before we add Cube to Claude, I need the names of every tool that creates something or kicks off an action. What are they?**

The Cube Software listing in the Claude marketplace shows nine such tools for the Cube MCP server, which connects Claude to the Cube financial planning platform. Seven begin with `create_`:

- `create_dashboard`
- `create_dimension`
- `create_formula`
- `create_planning_table`
- `create_tag`
- `create_task`
- `create_workflow`

The other two are `duplicate_scenario` and `initiate_import`. The remaining tools shown for the server have names that start with `get_` or `list_`. Cube states in the listing that the user's Cube permissions are enforced on every request.